**I assumed `--profile` only affects the one command. But after `ant auth login --profile work`, my plain `ant` commands all seem to run as `work`. Bug?**

It's expected. In Anthropic's `ant` CLI, a sign-in that names a profile (a stored sign-in), whether through `--profile` or the `ANTHROPIC_PROFILE` variable, makes that profile the active one. Every command that names no profile uses the active profile, and that includes a bare `ant auth login`. The active profile is `default` until you make another one active, which your sign-in did.

To check and switch back:

```bash
# An asterisk marks the active profile:
ant profile list

ant profile activate default
```